The accrual-schedule skill, part of the Fund Admin plugin for Claude, builds the period-end accrual schedule and is meant for use during month-end close. It does three things for each accrual: it computes the entry, cites the support and drafts the journal entry (JE). That JE is a draft for controller approval, not a posting.